**Our app uses Claude behind fixed features, and users never get open-ended prompting or output. We'll hold the Enterprise Frontier Safeguards key and bucket. Do I really have to verify thousands of customers one at a time?**

On Claude Platform you don't. An offering without open-ended prompts and output is non-promptable, and if you also hold the key and bucket, Enterprise Frontier Safeguards (EFS) has no customer eligibility check there. You use one user profile, the API record that identifies requests to Anthropic, for your whole application.

On a cloud platform, including Claude Platform on AWS, ask your account team first. Confirm your classification with the test in "Promptable and non-promptable offerings." EFS for customer traffic is in beta.